# Code review: moving an image annotation service from Claude Sonnet 4.6 to Claude Sonnet 5.6

The pull request changes the model for a Python service that asks Claude, through the Messages API, for bounding boxes and rescales them to the original image. These are the service's own settings after the change:

```python
MODEL = "claude-sonnet-5-6"
LONG_EDGE_LIMIT_PX = 1568
VISUAL_TOKEN_LIMIT = 1568
```

**Blocking: both limits are stale.** The 1,568 values applied to Claude Sonnet 4.6, Claude Sonnet 4.5, Claude Sonnet 4 and Claude Haiku 4.5. Rescaling with them on Claude Sonnet 5.6 can misplace points and boxes, and no error will reveal it. Please use:

```python
MODEL = "claude-sonnet-5-6"
LONG_EDGE_LIMIT_PX = 2576
VISUAL_TOKEN_LIMIT = 4784
```

**The cost estimate in the description is unchanged.** With the higher per-image limits, a 2,000×1,500 image takes about 2.5 times as many tokens on Claude Sonnet 5.6 as on Claude Sonnet 4.6. Text grows too: the same string produces around 30 percent more tokens, varying with content. Update the estimate and check that `max_tokens` still leaves room for a full answer.

**No effort level is set.** On Claude Sonnet 4.6 the omission meant `high`, and on Claude Sonnet 5.6 it means `medium`. Either request `high` to match the earlier level or attach results from a test across several levels.

**The capacity plan relies on Priority Tier.** Priority Tier isn't supported for Claude Sonnet 5.6. Our existing commitment can't be counted on for this traffic, so the plan needs to be redone without it before merge.